Baton, a persistent-memory plugin for Claude Code, treats every task as a folder with a logbook. Four local hooks, steps that run on particular events, keep tasks in that form:

- `PostToolBatch`
- `SessionStart`, which runs when a session starts
- `Stop`, which runs when Claude finishes responding
- `UserPromptSubmit`, which runs when a prompt is submitted